How long does an agent session's transcript last on Anthropic's managed harness? It remains until you delete it, since sessions (running agent instances) are stateful resources. Being stateful by design is why the beta product behind them, Claude Managed Agents, is not eligible for Zero Data Retention, abbreviated ZDR. The single exception is self-hosted Managed Agents under Legacy ZDR, the arrangement in which the full service runs on your infrastructure and you store that data yourself.